Starting an SSH server inside a Docker container on every connection lets Claude Desktop run a session there. Assume the container is `devbox`, its user is `dev`, and it lives on `build.example.com`. Add this to `~/.ssh/config`, with your own names:

```text
Host devbox-container
  User dev
  ProxyCommand ssh build.example.com docker exec -i devbox /usr/sbin/sshd -i
```

Test it first with `ssh devbox-container` on your computer. Once you get a container shell with no prompt, the value for the **SSH host** field in Claude Desktop is `devbox-container`.